Whichever cloud hosts your Claude agent, AWS, Google Cloud or Microsoft, there is a stable way to let slow tools report back later. Besides the Claude API itself, it exists on Microsoft Foundry, on both the Google managed and Anthropic managed versions of Claude Models on Google Cloud, on Claude Platform on AWS, on Amazon Bedrock and on Amazon Bedrock (bedrock-runtime). Two limits affect that last option: InvokeModel is required because Converse isn't supported, and AWS GovCloud is excluded. The Messages API feature in question, available on select models, is async tools.